Fatima upgraded git to 2.56 on a machine running an older Claude Code release. Her worktree, the isolated git working directory for her session, was refused with a message ending in `could not be resolved`. In the folder named after `the protected checkout`, she found a forgotten `.git` file.

Before Claude Code v2.1.302, with git 2.56 or later, that ending also appeared when this path held a stray `.git` file. Stray means that the path on the file's `gitdir:` line doesn't lead to a valid git repository.

Her recovery is to update Claude Code and try again. A second option depends on the file's contents: if the path on the `gitdir:` line no longer exists, she can delete the `.git` file and retry. The worktree itself should not be deleted.